**Getting a requester's email address**

To follow up with someone who asked for a connector in Claude Enterprise, you don't need a separate user lookup. An entry that names a member already holds their email address, along with their name and user ID. That's how the Admin API's Connectors API represents members throughout its results, which means saved responses contain personal data. The API is a beta (send `anthropic-beta: ce-connectors-2026-09-16`) and can't be used by organizations that have HIPAA readiness enabled.